**`oauth_app_id` must look like a client ID**

`oauth_app_id` identifies your app in Linked billing calls (Claude Platform OAuth, beta), and its value has to be in the form of a client ID. Any other form is rejected with `400` by the status check, `GET /v1/user_profiles/{id}`, and equally by the unlink endpoint, `POST /v1/user_profiles/{id}/unlink`. The unlink endpoint adds one more case: a request with no `oauth_app_id` at all gets `400` too. A well-formed unlink body looks like this:

```json
{"oauth_app_id": "clid_01ABcDeFgHiJkLmNoPqRsTuV"}
```